**Design note: tracking Safety Case responses after upload**

This note covers an internal job that follows up on response files for Enterprise Frontier Safeguards, which is in beta. A Safety Case is a set of messages that Anthropic asks us to investigate. We answer with a response file under `review-responses/` in our Case bucket, the storage bucket where Anthropic also writes the Safety Case file.

*Do not equate upload with acceptance.* A successful write shows only that the object exists. Anthropic gives no notice when a response file breaks a rule, so the job reads the Safety Case file to learn the outcome.

*Alert after a day.* Anthropic picks up responses on a schedule, which makes an `open` status shortly after upload unremarkable. If `status.type` remains `open` one day after our write, the job asks a reviewer to validate the response file and upload a replacement.

*Measure the deadline by write time.* The job records when each file was written. A valid response written within the 7 calendar days counts even if Anthropic's read comes later, so the closing time is not used to judge lateness. An invalid file does not get that protection, which is a reason to respond early enough to leave room for a fix.

*Confirm receipt from the reason.* For a closed case, the job marks the response as received when `status.reason.type` is `responded`. When `status.reason` is `null`, it marks the case as unconfirmed, since Anthropic may well have the response. On Claude Platform, the job then looks the case up in the Safety Cases API, where a reason is always given.